**One of my plugin dependencies in Claude Code has been sitting at 2.1.0 even though newer releases exist. Is auto-update broken?**

Probably not; check whether an installed plugin pins it. A plugin can declare an exact constraint in its `plugin.json`:

```json
{ "name": "secrets-vault", "version": "=2.1.0" }
```

With that entry, and no other plugin constraining the same dependency, Claude Code holds the dependency at `2.1.0`. Auto-update deliberately skips newer versions for as long as the pinning plugin is installed. Once you uninstall the last plugin that constrains the dependency, it goes back to following its marketplace entry on the next update.